# Decision guide: what to do next when bringing data into Claude Desktop on 3P

Claude Desktop on third-party (3P) handles a move between devices differently from an import of claude.ai history. These questions lead to the right action.

**1. Are you taking your Claude Desktop work to a new device?**
On the old device, check what an export moves, then export your data. On the new device, import the data, turn on plugins, skills, and scheduled tasks, and set up local MCP servers. The questions below cover claude.ai exports only.

**2. Does the import wizard say "That doesn’t look like a claude.ai export"?**
Select the `.zip` file of the claude.ai export in the state you downloaded it. When the export came as several `.zip` files, select them all together.

**3. Did that message appear after you clicked Import on the Review step, on a version before 4.23118.0?**
The export can still be valid. Have the app download the current Claude CLI binary, the helper program that runs imports and conversations, and import again. An export that you got by signing in must be fetched again first, since closing the wizard deletes it.

**4. Did the import fail with a code such as `IMPORTER_EXIT`?**

| Situation | Action |
|---|---|
| You signed in to fetch the export, and **Import** is still shown | Click **Import** again and keep the wizard open |
| Any other case | Run the import again from **Settings > Import & export** |

The open wizard matters because closing it deletes a fetched export, and fetching is limited in how often you can do it.